Which model should power a museum's visitor guide? The developer caches a large collection catalog and wants any refused question to move to another model without paying full price to cache the catalog again, so support for that is one of the selection criteria.

Fallback credit provides this on the Messages API. It is a beta feature, enabled with `fallback-credit-2026-07-01`, in which a refusal returns a token that discounts the retry. Its supported models, by family, are:

- Fable: `claude-fable-5-2`, `claude-fable-5-1`, `claude-fable-5`
- Mythos: `claude-mythos-5-2`, `claude-mythos-5-1`
- Opus: `claude-opus-5-6`, `claude-opus-5-5`, `claude-opus-5`
- Sonnet: `claude-sonnet-5-6`, `claude-sonnet-5-5`

If the guide runs on `claude-opus-5-5`, a refused request can be resent with its token to a permitted fallback model such as `claude-opus-4-8`. The beta goes on both requests, and the retry must happen within 5 minutes.